**Q: Is there any always-on-thinking Claude model where I can still set `budget_tokens`? And if so, can it also run with thinking disabled?**

One model fits: Claude Mythos Preview is the only model with thinking always on that accepts extended thinking, the mode configured with `thinking: {"type": "enabled", "budget_tokens": N}`.

It still can't run without thinking. Sending `thinking: {"type": "disabled"}` to Claude Mythos Preview returns a 400 `invalid_request_error` from the Claude API, worded differently than on other always-on models:

```text
"thinking.type.disabled" is not supported for this model. Thinking defaults to adaptive mode when not specified; use "thinking.type.enabled" with "budget_tokens" for extended thinking.
```

The fix matches the other always-on models: omit the `thinking` field, and the model defaults to adaptive thinking.